Under Anthropic's "Be clear and direct" principle, extra effort is something you ask for. Current Claude models, including Claude 4.6 and later models and Claude Haiku 4.5, should be told explicitly when you want more than the task strictly requires, because a vague prompt leaves the model to infer it.

Less effective:

```text
Create an analytics dashboard
```

More effective:

```text
Create an analytics dashboard. Include as many relevant features and interactions as possible. Go beyond the basics to create a fully-featured implementation.
```